Two SDK calls separate a Python developer who already has an environment from a Claude Managed Agents session. The first defines the agent: `agent = client.beta.agents.create(name="Coding Assistant", model="claude-opus-5-6", tools=[...])`, with the toolset entry filling the list. The second joins that agent to the environment and returns an object whose `session.id` and `session.status` can be read. That second call is `client.beta.sessions.create`:

```python
session = client.beta.sessions.create(
    agent={"type": "agent", "id": agent.id, "version": agent.version},
    environment_id=environment.id,
    async_tools={"type": "enabled"},
)
```